**Q: I'm adding MCP skill support to our agent host. Do I have to build the exact tools that SEP-2640 describes, like `read_skill`, to be compliant?**

No. SEP-2640, the Model Context Protocol Skills Extension proposal (created 2026-04-23, status Final), puts those tools in its Implementation Guidelines, which are recommendations for interoperable implementations and sit outside the normative specification. The host integration walkthrough shows one possible design, and you can structure tools, naming and routing to fit your architecture. The aim is that a skill served over MCP passes through the same loading and reading mechanics as a skill from the local filesystem, while staying tagged with its origin. Because the SEP is Final, it is kept as a historical record of the accepted design, so check the current MCP specification for authoritative requirements.